"Zoom Phone Smart Embed CRM Integration" is a use-case guide in the Zoom plugin, a partner-built Claude plugin kept in Anthropic's knowledge-work-plugins GitHub repository. The guide describes how to build communication workflows for a CRM (customer relationship management system) from three parts: Zoom Phone Smart Embed, Zoom Phone APIs authenticated with OAuth, and webhook/event ingestion. Its file is `partner-built/zoom-plugin/skills/general/use-cases/zoom-phone-smart-embed-crm.md`. The plugin as a whole is meant for planning, building, and debugging Zoom integrations.